Misdirected `ant` CLI requests carry their contents along: when a request intended for a self-hosted Claude Managed Agents server lands at `api.anthropic.com`, so do the keys, secrets, and other data inside it. This can happen even to a developer who logged in with `cma-server-admin login` and then passed or activated the resulting `cma-server` profile. The missing piece in such a case is the environment variable `ANTHROPIC_BASE_URL`, which the developer sets to the same URL that the login used.